Calling `client.beta.messages.tool_runner(...)` in the Anthropic Python SDK returns a runner, the beta object that executes tools for Claude. The call takes `model`, `max_tokens`, `tools`, and `messages`. Functions decorated with `@beta_tool` go straight into `tools`, and a `for` loop over the runner yields each message.

```python
from anthropic import Anthropic, beta_tool

client = Anthropic()

@beta_tool
def calculate_sum(a: int, b: int) -> str:
    """Add two numbers together.

    Args:
        a: First number
        b: Second number
    """
    return str(a + b)

runner = client.beta.messages.tool_runner(
    model="claude-opus-5-6",
    max_tokens=1024,
    tools=[calculate_sum],
    messages=[{"role": "user", "content": "What's 15 + 27?"}],
)
for message in runner:
    print(message)
```